Calling `sessions.resources.add()` will not attach a memory store to a Claude Managed Agents session, because `memory_store` is a type the method does not accept. Memory stores (public beta) are collections of text documents that persist across sessions, and they attach at session create time only. A store missing from `resources[]` at creation cannot be added to that session afterward. In the Python SDK, the store goes into the create call:

```python
session = client.beta.sessions.create(
    agent=agent.id,
    environment_id=environment.id,
    resources=[{"type": "memory_store", "memory_store_id": store.id}],
)
```